**Q: When Anthropic ships a new version of a tool, do I get a migration deadline? And can my code check support instead of me hardcoding a list?**

Most Anthropic-provided tools on the Claude API have a `_YYYYMMDD` suffix in their `type`, as in `web_search_20260318`. A new date appears when the tool's behavior, schema or model support changes. The older versions stay available so that existing integrations continue working, which means a new release doesn't by itself break your request.

Model support does need attention, as it differs from tool to tool and from version to version. For web search and code execution, your code can ask the Models API whether a given model accepts them. For other tools, consult the compatibility information for that tool.